A cloud administrator at a nonprofit has entered the workspace ID and region for Claude Platform on AWS in Claude Desktop and checked the spelling twice. **Test connection** still fails, this time with HTTP 403.

That result points to the AWS account, so she checks two things there. The first is outbound web identity federation, a prerequisite that has to be turned on once for the AWS account. The second is the IAM principal that Claude Desktop authenticates as, which needs the permissions in the IAM policies required for Claude Platform on AWS. The same two checks apply when the test shows a message saying that outbound web identity federation is disabled. If she is reusing a role from an Amazon Bedrock setup, that role also needs the Claude Platform on AWS policy.